A developer choosing a Claude model may wonder whether some models are missing from the direct prompting interface, or missing from it on one particular cloud. None are. Every Claude model carries the "Available" status on every supporting platform, from the Claude API to Microsoft Foundry. The interface with this full coverage is the Messages API.